The Raw Recording Sample is one of Zoom's official sample applications for the Meeting SDK on Linux, hosted on GitHub as zoom/meetingsdk-linux-raw-recording-sample. The Zoom plugin's `meeting-sdk/linux` skill describes it as a traditional C++ approach configured through a config.txt file. It demonstrates the complete raw data workflow, the setup of PulseAudio, and Docker support for multiple Linux distributions.